Inside a desktop plugin for video editors, which writes chapter titles through the Claude API, an old function compares the server's certificate with a stored copy and refuses to connect if the two differ. This technique is called certificate pinning.

That function needs to go. The certificates for `api.anthropic.com`, `platform.claude.com`, and `claude.ai` are moving to P-384 keys, so developers should remove any pin on a leaf certificate (the server's own) or on an intermediate certificate (one between the leaf and the root).

Most clients need no changes for the switch, but the time to check is now. The plugin's developer has two jobs: delete the leaf and intermediate pins, and confirm that the client, along with any proxy it goes through, supports P-384. A request to `https://code.claude.com/docs`, which uses P-384, tests the second point when it is made with the same client, proxy, and TLS settings.